Turning PDF pages into pictures involves choosing a format, a resolution and, optionally, a page range. The format is `-png` or `-jpeg`, the resolution follows `-r`, and a range such as pages 1 through 3 is written `-f 1 -l 3`. JPEG quality is set with `-jpegopt quality=85`. These options belong to pdftoppm from poppler-utils, and the REFERENCE.md of the pdf skill in anthropics/skills combines them with resolutions of 200, 600 and 300.

```bash
# JPEG with a quality setting
pdftoppm -jpeg -jpegopt quality=85 -r 200 document.pdf jpeg_output
# Pages 1-3, high resolution
pdftoppm -png -r 600 -f 1 -l 3 document.pdf high_res_pages
# PNG at resolution 300
pdftoppm -png -r 300 document.pdf output_prefix
```